Priya runs a language-tutoring app on Claude Models on Google Cloud (Anthropic managed). She wants Claude's request traces forwarded to her monitoring service, and out of habit she is about to run `ant auth login` in a shell where `ANTHROPIC_API_KEY` is still exported.

What she needs to create is a telemetry destination, the setting that gives the API an OTLP endpoint for OpenTelemetry spans and the way to authenticate with it. On Claude Models on Google Cloud (Anthropic managed), destinations are managed with Google Cloud credentials, through the SDK, the CLI, or HTTP requests.

With the `ant` CLI, she should skip `ant auth login` and clear CLI credentials such as `--profile` and `ANTHROPIC_API_KEY`. If she prefers plain HTTP requests, for example with cURL, she uses the base URL for organization-level routes, which ends in `/claudeOrganization/invoke`.